Most nights the crossword-construction pipeline finishes cleanly. On tricky themed grids it crashes in the function that handles the smarter model's replies, which assumes that every reply has the same shape. The crashes began after the developer limited how often the fast model may ask for help.

The pipeline uses the Claude API advisor tool (beta), where an executor model consults a more capable advisor model, and the limit is the tool's `max_uses` field, a cap on consultations per request. The `content` of an `advisor_tool_result` block is a union of several shapes. When a request exceeds `max_uses`, `content` is this member:

```json
{"type": "advisor_tool_result_error", "error_code": "max_uses_exceeded"}
```

The handler should test for the type `advisor_tool_result_error` before treating `content` as advice. If themed grids need more consultations, the developer can raise `max_uses` in the tool definition.